Tomás is a new chief of staff with three problems: his tasks and calendar are scattered, he can't find documents spread over the company's many tools, and his odd mix of duties matches no standard job. Three of the 11 plugins that Anthropic open-sourced for Cowork line up with these. A plugin bundles skills, connectors, slash commands, and sub-agents to make Claude a specialist. The Productivity plugin manages tasks, calendars, daily workflows, and personal context. The Enterprise search plugin finds information across a company's tools and docs. The Plugin Create/Customize plugin creates and customizes new plugins from scratch, which covers the duties that have no ready-made match. Tomás can install all three directly from Cowork.